**`mount_path` across multiple repositories (Claude Managed Agents, Ruby SDK)**

`mount_path` sets where a repository is mounted in a Claude Managed Agents session (beta), and it is specified per repository. When one session works with several GitHub repositories, its `resources` array contains a separate `github_repository` hash for each. In the Ruby array below, the frontend and the backend get different paths, and each hash includes its own `authorization_token` field.

```ruby
resources = [
  {
    type: "github_repository",
    url: "https://github.com/org/frontend",
    mount_path: "/workspace/frontend",
    authorization_token: "ghp_your_github_token"
  },
  {
    type: "github_repository",
    url: "https://github.com/org/backend",
    mount_path: "/workspace/backend",
    authorization_token: "ghp_your_github_token"
  }
]
```